**I'm new to Agent Skills on the Claude API. What actually goes into a custom Skill, and where does the main file sit?**

A custom Skill is packaged as a directory, called a Skill bundle. Its one required file is `SKILL.md`, which has YAML frontmatter holding a `name` and a `description`. Alongside it you can include whatever supporting scripts or resources the Skill needs. Placement matters at upload time: `SKILL.md` has to be either at the root of the upload or at the top level of a single folder that encloses everything. For a bundle named `financial_skill/`, the path `financial_skill/SKILL.md` meets the rule, while burying the file in a deeper subfolder does not.